**Refetching transcripts without storing duplicates**

Downloading a transcript a second time returns messages you already hold, yet polling the Claude Compliance API for remote session activity (Claude Enterprise, `order_by=updated_at`) requires it. Each time a session reappears, its transcript should be pulled again, and an identical `updated_at` is no exemption. Duplicates are removed afterward at two levels: one row per session, taken from the most recent listing entry, and one row per message. The key in both cases is the record's `id` field.